Tuning an app on the same cases used to score it risks overfitting, and a reader needs a way to see that happening. Placing each round's score on the cases that were read next to its score on held-out cases makes any widening distance visible, and a divergence from round to round gets called out in words. This comparison is the job of train-split improvement in the per-round table of `/claude-api hillclimb`, the eval loop for Claude-powered apps; the train gain is never offered as the result.